**I missed Code w/ Claude 2026. Was there a talk on recent Claude Code changes, and can I still see it?**

Yes on both counts. Code w/ Claude 2026 included a session titled "What's new in Claude Code," and a recording of it is available to watch on the session's page at claude.com. The session was a twenty-minute summary of what was new in Claude Code, and it was organized around three things: what shipped, why it was built, and how to get started. That means it addressed the reasoning behind the releases and the first steps for using them, in addition to listing what came out. The session page is at https://claude.com/code-with-claude/session/ldn-whats-new-in-claude-code.